**How do ZDR and HIPAA readiness change what the Compliance API records from local sessions?**

Each changes it differently. Local sessions are those run on users' machines, in apps such as Cowork and Claude Code.

When zero data retention (ZDR) is in effect for a local session, Anthropic's Compliance API does not capture that session, so don't expect to find its transcript there.

When an organization has HIPAA readiness enabled, capture still happens but is narrower and shorter. Only Cowork and Claude Code local sessions are captured, and their transcripts are stored for 30 days. For comparison, the general default for local session transcripts is 6 years.